**Tokenization in Claude Haiku 5.5**

A tokenizer is the component that splits text into tokens, the units in which a Claude model's input, output, limits and costs are counted. Claude Haiku 5.5 uses the newer tokenizer that Claude 4.7 and later models also use. Claude Haiku 4.5 did not use it, so one piece of text has two different lengths depending on which of the two Haiku models reads it.

The size of the gap is approximately 30 percent. Input text sent to Claude Haiku 5.5 yields about that many more tokens than identical text sent to Claude Haiku 4.5. The increase comes from the tokenizer and appears on every model that uses it, so it isn't a peculiarity of Claude Haiku 5.5.

Thirty percent is a rough guide and not a conversion constant. How much a particular prompt grows depends on what the prompt contains, and two documents can grow by different proportions. A figure obtained by multiplying an old count by 1.3 is therefore only an estimate.

It helps to separate what the tokenizer touches from what it leaves alone. The structure of Claude API requests and responses is independent of the tokenizer, so no field changes its name or position because of it. Quantities are another matter: anything an application measures or budgets in tokens takes a new value on Claude Haiku 5.5. The `max_tokens` setting and cost estimates are two places where an application depends on such quantities.